**Watching plugin finding rates, costs, and durations in Claude Code**

An organization that wants to see how often a plugin reports findings, what it costs, or how long it takes can get that data in the observability stack it already runs. Hooks from official-marketplace plugins can emit metrics for each invocation, and Claude Code records each emission as an OpenTelemetry event. The trigger is specific to plugins from the official marketplace. In the telemetry backend, these records appear as `claude_code.hook_plugin_metrics`, with `event.name` set to `"hook_plugin_metrics"`.